# Practice problems: getting Claude beta values right

A beta value is the string a request sends to opt into a beta feature.

**1.** A first-party Claude API request has `"fallbacks": "default"` and sends `server-side-fallback-2026-06-01`. What is wrong?

*Solution.* The June value covers only the array form of server-side `fallbacks`. The `"default"` form needs `server-side-fallback-2026-07-01`, which the array form accepts as well.

**2.** A Vertex AI team wants to change tools by value mid-conversation with `inline-tools-2026-09-15`. Is that beta listed for them?

*Solution.* No. It is listed for the Claude API, Claude Platform on AWS, Microsoft Foundry and Claude Models on Google Cloud (Anthropic managed), which is a different platform from Vertex AI. Tool changes are still in beta on Vertex AI, by reference, under `mid-conversation-tool-changes-2026-07-01`. Amazon Bedrock has the feature in beta too, though per the docs not through InvokeModel.

**3.** What does an organization need for per-message `effort` (set in a system message's `output_config`) on Vertex AI?

*Solution.* A supported model and the header value `mid-conversation-output-config-2026-07-01`. On Vertex AI and the Claude API, any organization that sends it has access. Claude Platform on AWS leaves out the Mythos models, and Foundry offers it for Claude Opus 5.6 and the Fable and Mythos models only on Hosted on Anthropic deployments.

**4.** Code written for Vertex AI sends this header and is then pointed at Bedrock InvokeModel:

```
anthropic-beta: thinking-binding-controls-2026-08-01
```

*Solution.* The beta for thinking block-binding controls keeps its name, but InvokeModel expects it in the `anthropic_beta` body field. The header placement is correct for Vertex AI and for Claude in Amazon Bedrock.